A "Plan a vacation" prompt that comes from a Travel Server asks for the weather on the travel dates, yet forecasts are provided by a separate Weather Server. The model can still make the `checkWeather` call, because an AI application using the Model Context Protocol (MCP) gives the model the tools of all its connected servers. A prompt, which is an instruction template the user invokes, is therefore not limited to the tools of the server that provided it.